**An `unspecified` mark is valid, and an empty field may prove nothing**

Two results can mislead a platform checking whether it marked a customer as eligible for Enterprise Frontier Safeguards (EFS). A type of `unspecified` may look incomplete, but marks created in the Claude Console can have it and remain valid. An empty `policy_attestations` (Java and PHP: `policyAttestations`; C# and Go: `PolicyAttestations`) may look like no mark, yet it can simply reflect a missing beta. For a response that can confirm the mark, retrieve the user profile with `platform-efs-attestation-2026-11-05`.